**A beekeeping assistant saves hive logs two ways, and one breaks**

A beekeeping app's agent on Claude Managed Agents (beta, header `managed-agents-2026-04-01`) records hive inspections. When it edits its notes as files, everything works. A helper script in the same `limited` cloud sandbox posts a new memory through the Claude API and receives 403.

The two paths follow different rules. Memory store writes sent as API calls from such a sandbox already fail with 403, whichever organization owns the key. That covers creating, updating or deleting memory stores or memories, archiving a store, and redacting a memory version.

File access is separate: the agent can still read and write files in stores mounted under `/mnt/memory/`, as far as each store's access mode allows. The developer can let the agent write its logs there and run the API-based memory changes outside the sandbox.